**Q: New to thinking on the Claude API here. How much reasoning can one request do before the connection becomes a problem?**

The rough marker is 32,000 tokens of thinking. A request that goes beyond about that much can run into timeouts and connection limits, and batch processing is the right way to send it.

Even below that level, plan for slower replies, because any response takes longer when Claude thinks. If latency is the real concern and the task doesn't need such deep reasoning, lower `output_config.effort`, which scales down the whole response, including the thinking. For workloads that do need very long reasoning, move them to batches.